# A galley screen with room for two lines

A sailing app written in Rust shows provisioning advice on a small screen below deck. Questions such as how much water six crew need for a long passage deserve real working-out, yet the display fits little text. The developer wonders whether this takes two requests, one to reason and one to shorten.

A single request in the Anthropic Rust SDK (in beta) can carry all three settings. `.system(...)` sets the system prompt, the standing instruction for the reply. `.thinking(...)` selects adaptive thinking, and `.output_config(...)` holds the effort level:

```rust
let question = MessageParam::user("How much water for six crew over nine days?");
let params = MessageCreateParams::builder()
    .model(Model::ClaudeOpus5_6)
    .max_tokens(1024)
    .messages([question])
    .system("Be brief.")
    .thinking(ThinkingConfigAdaptive::new())
    .output_config(OutputConfig::new().effort(EffortLevel::High))
    .build();
let message = client.messages().create(params).await?;
```

All three calls come before `.build()`. Effort has its method on `OutputConfig`, where `EffortLevel::High` is passed.